`Bearer ` followed by another API key is the header value that makes a single request use that key in SDKs for Claude API version `2026-10-21`. PHP puts it under `Authorization` in `extraHeaders`, Ruby under `"authorization"` in `extra_headers:` (not `"x-api-key"`), and TypeScript under `Authorization` in the `headers` of the request's options.

```php
'extraHeaders' => ['Authorization' => "Bearer {$otherKey}"]
```

```ruby
extra_headers: {"authorization" => "Bearer #{other_key}"}
```

```typescript
headers: { Authorization: `Bearer ${otherKey}` }
```